# Maintainer's note: changing the model or platform behind our status bar

Our Python service feeds a status bar from thinking titles, the beta Messages API feature that streams short descriptions of what Claude is working on. This is the call:

```python
import anthropic

client = anthropic.Anthropic()

with client.beta.messages.stream(
    model="claude-opus-5-6",
    max_tokens=16000,
    betas=["thinking-display-titles-2026-12-01"],
    thinking={"type": "adaptive", "display": "titles"},
    messages=[{"role": "user", "content": "Compare three caching strategies for a news site."}],
) as stream:
    for event in stream:
        if event.type == "thinking" and event.thinking:
            print("status:", event.thinking, end="", flush=True)
        elif event.type == "text":
            print(event.text, end="", flush=True)
```

Titles are read from `event.thinking` and the reply from `event.text`.

**Swapping the model.** Titles are not tied to adaptive thinking, since extended thinking supports them as well, on Claude 4 and later models. The 4.x IDs are `claude-opus-4-8`, `claude-opus-4-7`, `claude-opus-4-6`, `claude-sonnet-4-6`, `claude-opus-4-5-20251101` and `claude-haiku-4-5-20251001`. The others are `claude-opus-5`, `claude-opus-5-5`, `claude-opus-5-6`, `claude-sonnet-5`, `claude-sonnet-5-5`, `claude-sonnet-5-6`, `claude-haiku-5-5`, `claude-fable-5`, `claude-fable-5-1`, `claude-fable-5-2`, `claude-mythos-5`, `claude-mythos-5-1`, `claude-mythos-5-2` and `claude-mythos-preview`.

**Swapping the platform.** Besides the Claude API, titles are in beta on Microsoft Foundry, Claude Platform on AWS, both the Google-managed and Anthropic-managed versions of Claude Models on Google Cloud, Amazon Bedrock, and Bedrock's `bedrock-runtime` endpoint.

**The combination to watch.** On `bedrock-runtime`, Claude 4.6 and earlier models (Claude Opus 4.6, Claude Opus 4.5, Claude Sonnet 4.6 and Claude Haiku 4.5) might respond to the beta header with a 400 error. If that occurs, stop sending the header and change `display` to a different value.